Most first-party Claude API features carry over to Claude Models on Google Cloud (Anthropic managed), and several of the exceptions still work under conditions, such as self-hosted sandboxes in beta. One exception is simply unavailable: MCP tunnels. A design that depends on MCP tunnels can't run on this Anthropic-operated platform, so a developer targeting it has to plan an approach that does without them.